Some time ago, an HR onboarding tool stopped using its Amazon S3 bucket with Claude Platform and deleted the CloudFormation stack that held Anthropic's IAM roles. Plans have changed, and the team wants the bucket back in service. The template is still in the repository, so an engineer suggests rerunning the deploy command and picking the bucket in the Claude Console.

Redeploying won't be enough. With customer-owned storage for Enterprise Frontier Safeguards (EFS), which is in beta, deploying the CloudFormation template again doesn't restore Anthropic's access after the stack has been deleted. The team needs to contact its Anthropic account team before selecting the bucket for a workspace.

A successful save wouldn't settle the question either. On Claude Platform on AWS, or with fixed role names, a **Draining** bucket (formerly used, now off every workspace) isn't checked before the save, which can succeed while Anthropic can't write to it.